**Q: I launched the legal-clinic setup from inside a project folder and got a warning that the plugin might be "project-scoped." What is that about?**

That is the install scope check in the cold-start-interview skill, the setup interview of the legal-clinic plugin in Anthropic's claude-for-legal GitHub repository. Before orientation, the skill tells Claude to look at the working directory. When that directory is inside a project instead of your home directory, Claude is to warn you once that the plugin may be project-scoped and able to read files only in that directory. You then choose: continue with project scope and move your files into that folder, or pause and reinstall user-scoped, as QUICKSTART.md describes. In the home directory, the check is skipped silently.